# Briefing: what the early reachability audit leaves behind

The early reachability audit, stage 2 of the attack-surface-analysis skill in the Claude Security plugin for Claude Code, maps code reachable before authentication, without victim interaction, or before a required protocol state transition. Step 8 defines its outputs.

**Records.** Each finding's record goes under `findings/`, and the trace of every other item goes in `inventory.md`, so that every claim can be checked against its trace. The report is Claude's final message and has to stand alone.

**Handoff.** The file `handoff.md` is written for stage 3. It contains:

- the pin, given in the starting instructions, to which every reachability claim is relative
- the entry points
- the authentication boundary locations, one per mechanism, with file:line
- a summary of the implemented state machine (state variables and dispatch structure)
- the security enforcement points recorded along the way
- counts of intended-early and unintended-early items
- summary numbers and open items

**Report.** The report gives numbers rather than adjectives. It states the entry points inventoried and the lines of code (LoC) reachable before each boundary, both absolute and as a percentage of core LoC, with a record of what counted as "core". Where a boundary is configuration-created, meaning that configuration decides whether it exists at all, both configurations are reported. The report also gives items per boundary and per intent class, state-ordering findings by shape, and unintended-early and boundary-bookkeeping findings by boundary. Unproven items, whose traces could not be completed, are listed separately.

**Limit.** The skill tells Claude to stop before publishing or reporting anything. Vulnerability reports, public patches, and maintainer contact belong to the user, and the inventory and findings are left for the user.